Logins work end to end on a film-festival submissions portal built with NextAuth.js v4, where the developer wrote a custom function to trade Claude's authorization code for tokens. He assumes the library still verifies whatever comes back.

It does not. When its token request is replaced with a custom one, NextAuth.js v4 skips the checks in Steps 2 and 4 of Sign in with Claude (beta), including the check of the ID token's signature. Other authentication libraries might behave the same way after that kind of replacement.

The portal's own code has to fill the gap. For Step 2, it checks the `state` and `iss` that arrive on the callback before the code is exchanged. For Step 4, it validates the ID token that `auth.claude.com` returns, signature included. Only after that does Step 5 create or link the filmmaker's account.